An engineering manager is comparing code-review plugins for her team and needs a plain inventory of what each one ships with before a planning meeting.

For Verity by Codacy, the plugin in the Claude marketplace described as a pair programmer for coding agents, the listing names six included components. The `analyze` component runs an independent AI review of the current change on demand. With `feedback`, a user's comments about Verity go to the Verity team verbatim. Setup in a project is handled by `init`. Quality metrics come from `insights`, which also manages suggestions for evolving the Standard, the set of rules chosen at setup. The `learn` component views and manages accumulated project knowledge, and `memory` browses, queries and extends the project knowledge graph at `.verity/memory/`. Separately from these six, the plugin also includes six hooks.